Managed Agents is the API on Claude Platform that vaults belong to, vaults being per-user collections of credentials that sessions reference by ID. Its status is beta, and it covers all models. The beta is offered in three places: the Claude API, Claude Platform on AWS, and Claude Models on Google Cloud (Anthropic managed). The release status and the model coverage are identical across those three.